**Five skills and one component that runs the close**

Building accrual schedules, checking spreadsheets, rolling accounts forward, writing variance commentary and creating Excel files are handled by five separate skills, named `accrual-schedule`, `audit-xls`, `roll-forward`, `variance-commentary` and `xlsx-author` respectively. A sixth item, `month-end-closer`, carries out the month-end close as a whole. All six come packaged in Month End Closer, a plugin listed in the Claude marketplace on claude.com.